One 4.x version and three 5.x versions make up a four-model group that a company can serve to its customers with Enterprise Frontier Safeguards (EFS). The group is available in beta on the Messages API when the platform is the Claude API or Claude Models on Google Cloud (Anthropic managed). It is absent from the EFS lists of Claude Models on Google Cloud (Google managed) and Amazon Bedrock (bedrock-runtime). Its members are the Sonnet models: Claude Sonnet 4.6, Claude Sonnet 5, Claude Sonnet 5.5 and Claude Sonnet 5.6.